**Q: Does a federation issuer's URL only need to point at the right host, or is matching stricter than that?**

It is stricter. On a Claude API federation issuer, which records an external OIDC identity provider your organization trusts for the RFC 7523 jwt-bearer grant, the `issuer_url` must match the JWT's `iss` claim exactly. Sharing a host is not enough; the two values have to be the same.

For instance, an issuer with `issuer_url` set to `https://token.actions.githubusercontent.com` corresponds to JWTs whose `iss` claim is precisely `https://token.actions.githubusercontent.com`. To check the stored value, call `GET /v1/organizations/federation_issuers/{federation_issuer_id}` with an `org:admin` OAuth access token (not an Admin API key) and compare it with your token's claim.